**A 400 error when forcing a tool call**

Forcing a tool call fails with a 400 error on four models as of October 2026: Claude Fable 5.1, Claude Mythos 5.1, Claude Opus 5.5 and Claude Sonnet 5.5. A developer who moves a Messages API integration to one of them, including one built on strict tool use with `strict: true`, needs to stop forcing the call. The setting responsible is `tool_choice`. Its values `any` and `tool` trigger the error on these models, so it should stay at the default, `auto`.